When a test case feeds a PDF or an image to a Claude application, a reviewer of the eval will want to see that document next to the conversation. The claude-api skill's full report viewer shows it ahead of the first user turn, provided the runner recorded it on the case's result row:

```json
"attachments": [{"kind":"pdf","ref":"baseline/inputs/case_3.pdf","alt":"source doc"}]
```

For input artifacts, then, the slot to fill is `attachments` on the row in `results.jsonl`.